**Questions and answers on Anthropic's `compute_max_api_fit`**

*Where does the function come from?*
It is a Python example in "Best practices for computer and browser use with Claude", which Anthropic published on May 13, 2026 as practical guidance for developers building these integrations. Anthropic also released a new demo implementation with the article, encapsulating some of the best practices and adding tools for developing on Claude's computer use capabilities.

*What does it compute?*
It returns the largest screenshot size that fits the API limits at the original aspect ratio:

```python
def compute_max_api_fit(native_w, native_h):
    aspect = native_w / native_h
    h_from_pixels = math.sqrt(MAX_PIXELS / aspect)
    w_from_pixels = h_from_pixels * aspect
    if native_w >= native_h:
        w = min(w_from_pixels, MAX_LONG_EDGE)
        h = w / aspect
    else:
        h = min(h_from_pixels, MAX_LONG_EDGE)
        w = h * aspect
    w = min(w, native_w)
    h = min(h, native_h)
    return int(w), int(h)
```

*Which constants does it need?*
For the Claude 4.6 family (Opus 4.6, Sonnet 4.6, Haiku 4.5), `MAX_LONG_EDGE` is 1568 and `MAX_PIXELS` is `1_150_000`. They mirror that family's API limits of 1568 pixels on the long edge and 1.15 megapixels, past either of which an image is internally downscaled. For Claude Opus 4.7 the values are 2576 and 3.75 MP.

*How are portrait images handled?*
When `native_h` is larger than `native_w`, the height is the long edge, so the height is capped at `MAX_LONG_EDGE` and the width is derived from it.

*Can it enlarge a small screenshot?*
It never upscales beyond native size. With the 4.6 constants, a 1024x768 input would have room for roughly 1238x929, but the two final `min` calls return it as (1024, 768).

*What remains for the developer afterward?*
After a resize, the click coordinates arrive in the specified display resolution, and they must be scaled back to the actual screen resolution before the click is executed.